**Q: I've always put `mode: "plan"` in the `Agent` tool input to control a subagent's permissions. After upgrading the TypeScript Agent SDK it does nothing. Bug?**

That's expected. On Claude Code v2.1.212 or later, the `mode` field of `AgentInput` is deprecated and ignored. It still appears in the type, so your code compiles, but the value has no effect. The SDK version tracks the Claude Code version it bundles, with matching patch numbers, so an SDK upgrade can bring this change with it.

A subagent, meaning the agent that the `Agent` tool launches, now runs in one of two permission modes: the parent session's mode, or the `permissionMode` in the subagent's own definition. The subagent inheritance rules decide which of the two applies, so setting `permissionMode` in the definition does not by itself settle the outcome.